**Authorizing a third-party API versus authorizing access to the MCP server**

A developer whose Model Context Protocol (MCP) server needs OAuth access to another company's resource server can have the MCP server play the OAuth client role and send the user to a URL that starts the flow. The same technique is off limits for a different goal: under the 2026-07-28 MCP specification, a server MUST NOT depend on it to authorize users for the server itself, since that belongs to the separate process called MCP authorization. The technique is URL mode elicitation (`mode: "url"`), whose design could change in later protocol revisions.